**Adapting my connection string for a test restore**

*I copied the connection string out of our Kubernetes server values file for self-hosted Claude Managed Agents. Can I hand it to `pg_restore` unchanged to test a backup?*

No, it needs up to three edits. Change the database to `<database>_restored`, the second database created for the test. Remove any password, since the command prompts for it. If the string contains a certificate path, point it at a copy on the machine you're working from. Then run the load with a `pg_restore` of the same major version as your database server:

```bash
age -d -i cma-backup.agekey cma_server-<old-version>.dump.age \
 | PGSSLMODE=require pg_restore -d '<connection-string-for-restored-database>' --no-owner --exit-on-error
```

Replace the two file names with the paths of your backup key and backup. An error-free load is a pass. Leave that database without a server.